**Q: I keep seeing an SEO command listed in Anthropic's Marketing plugin. What does it do, and what do I get at the end?**

That is the `seo-audit` skill, run as `/seo-audit`, in the Marketing plugin of Anthropic's GitHub repository anthropics/knowledge-work-plugins. It runs a comprehensive SEO (search engine optimization) audit with five parts: keyword research, on-page analysis, content gaps, technical checks and competitor comparison. The result is a prioritized action plan, split into quick wins and strategic investments, that a marketer can execute immediately.

The plugin is primarily designed for Cowork, Anthropic's agentic desktop application, and also works in Claude Code. It installs with these commands:

```bash
claude plugin marketplace add anthropics/knowledge-work-plugins
claude plugin install marketing@knowledge-work-plugins
```